Medium thinking effort was the sweet spot for Claude 4.6 models in Anthropic's end-to-end UI automation tests, reported May 13, 2026 in "Best practices for computer and browser use with Claude." It reached close to the highest task success rate using roughly half the output tokens of high effort, and performance somewhat plateaued beyond it. When tasks were retried, medium and high converged to the same success rate.